Tool definitions that add up to 18k tokens take that space in the context window before Claude does any work on a Claude API request. Anything above 10k tokens of definitions is a signal to load tools on demand with the tool search tool. The opposite signals point to standard tool calling without search: each tool is needed in each request, or all the definitions together stay under 100 tokens.